The stop reason `tool_use` takes priority whenever Claude halts a Claude API turn to call client tools, meaning tools that your own code runs. It still applies when the response also contains a `server_tool_use` block, a call to an Anthropic-run tool such as `web_fetch`, that has not executed. The other candidate, `pause_turn`, never appears on a response in which a client `tool_use` block is waiting for your answer.